**`is_error: true` stands in for running the tool**

`is_error: true` on a `tool_result` content block tells Claude that a tool call failed. With fine-grained tool streaming on the Claude Messages API, it is the response when the accumulated input for a call turns out to be invalid or incomplete JSON. Such a call cannot be executed, so the application reports the failure back to Claude instead. One case is handled differently: a strict tool call whose block stays open receives no error result, and the application leaves that call out of its next request.